**Signing in to the MCP Registry with a GitHub device code**

Entering a short terminal code at https://github.com/login/device is how a developer proves their GitHub identity before publishing to the official MCP (Model Context Protocol) Registry, now in preview. The prompt and result look like this:

```text
To authenticate, please:
1. Go to: https://github.com/login/device
2. Enter code: ABCD-1234
3. Authorize this application
Waiting for authorization...
```

```text
Successfully authenticated!
✓ Successfully logged in
```

The OAuth flow behind this output comes from the `mcp-publisher` CLI tool, started in the server project directory with `mcp-publisher login github`. For now it cannot be used to publish under an organization's namespace.